**Which setting is faster, and which uses fewer tokens?**

Before choosing a setting for a contract-summary feature built on the Claude API, a developer can answer this question with measurements. Pick one representative prompt and send it unchanged at each of Claude's effort levels. Note how many tokens each run used and how long it took, and place those figures next to each other. Because the prompt never changes, the runs can be compared directly. This procedure is the one that Anthropic demonstrates in "Comparing effort levels," a Claude Platform thinking example.